Planning a two-phase rollout for a museum network's conversation archive, a developer wants the first phase to depend only on products whose support is settled. The Compliance API session endpoints on Claude Platform, which return transcripts to Claude Enterprise organizations, state coverage per product. Coverage is stable for Cowork sessions (both local, on users' machines, and remote, in the cloud), Claude Code sessions, and Claude for Microsoft 365 sessions, so those belong in phase one. Coverage is in beta for Claude Science, the Claude add-ins for Google Docs, Google Sheets, and Google Slides, Claude in Chrome, Claude Tag, and the new projects experience. The archive can tell the groups apart by `product_surface`: `cowork_remote` is stable, for example, while `claude_tag` is in beta.